Priya has just cloned her team's monorepo onto a new laptop and wants to score one small Claude Code plugin that sits in a subfolder. A question appears in her terminal before anything runs, and she is about to accept it, thinking it covers that subfolder for this one test.

The question is `Trust this plugin directory?`. Claude Code asks it when `claude plugin eval`, the command that runs a plugin's test cases (v2.1.269 or later), targets a directory she hasn't trusted yet. The prompt comes before Claude Code loads anything from that directory.

Her answer reaches further than she expects. Answering yes inside a git repository trusts the whole repository, not only the plugin's subfolder. That trust also holds for interactive `claude` sessions. Priya should say yes only if she is willing to trust the entire monorepo for her everyday Claude Code work as well.